"The newer ones get excluded from something, but I forget what," a teammate remarks while pairing on a crossword-blog digest, in which Claude opens puzzle blogs and summarizes the day's trickiest clues. The developer wants the code comment to be exact.

The digest relies on the web fetch tool of the Claude Messages API. For its versions `web_fetch_20260209` and later, the exclusion names two zero data retention (ZDR) arrangements: Legacy ZDR and EFS ZDR. Those versions are not eligible for either one by default.

Dynamic filtering is the cause. It lets Claude 4.6 and later models and Claude Mythos Preview write and run code that pares down a fetched page before it reaches the context window. The basic `web_fetch_20250910` predates it. On newer versions, `"allowed_callers": ["direct"]` in the tool definition disables it. The tool overall is ZDR eligible, with restrictions for Covered Models.